A maintainer sizing up a deprecation asks three questions about an old logging function: which files use it, what the calls look like, and how many there are. Claude Code's Grep tool, which searches file contents, answers each with a different output mode.

`files_with_matches`, the default, lists paths without any line content. `content` shows the matching lines along with file and line number. `count` reports how many lines match in each file and then a total over all matching files. With a `multiline` pattern able to match a line break, `count` tallies matches instead of lines.

While paging through `content` results, an `offset` beyond the final match returns `No entries at this offset` when the pattern does have matches. Claude then widens or resets the offset rather than deciding the function is unused.